**I'm new to this. What exact string identifies Claude Opus 4.7 in a request, and does it change if I go through Google Cloud or Microsoft?**

The string is called the model ID, and for Claude Opus 4.7 it is:

```
claude-opus-4-7
```

Note the hyphens between the version digits. That same ID applies on the Claude API, Microsoft Foundry, Claude Platform on AWS, and Claude Models on Google Cloud, in both the Google managed and the Anthropic managed offerings. So moving between those five platforms doesn't change the ID. Amazon Bedrock is the exception: there the ID is `anthropic.claude-opus-4-7`, or `global.anthropic.claude-opus-4-7` on bedrock-runtime.